**Does the federation rule use the Default Workspace or another one?**

That question decides whether Anthropic workload identity federation (WIF) setup has one more step. A service account sits in the Default Workspace from the start, so a rule for that workspace needs nothing extra. For any other workspace, token exchange needs the account added to it, using the same `wrkspc_...` ID as the rule. Service account endpoints of the Claude Admin API take an `org:admin` OAuth token, not an API key. For a service account `sa`, the Python SDK method is `service_accounts.workspaces.add()`:

```python
client.beta.organization.service_accounts.workspaces.add(
    sa.id, workspace_id="wrkspc_...", workspace_role="workspace_developer"
)
```